`ANTHROPIC_WEBHOOK_SIGNING_KEY` connects a webhook signing secret to the Claude Rust SDK. Put the secret in this environment variable, then construct the client with `Client::from_env()`, which reads it from there. The client uses that secret when it checks a Managed Agents (beta) delivery, so the verification call itself takes only the raw request body and the headers.

```sh
export ANTHROPIC_WEBHOOK_SIGNING_KEY="<your signing secret>"
```

```rust
let event = client.beta().webhooks().verify(&body, &headers)?;
```